How does a tool entry on a Claude Managed Agents agent know which MCP server it belongs to? It repeats the server's name. The declaration in `mcpServers:` assigns `name: 'github'`, and the matching element of `tools:` cites that value as `mcpServerName`. In the Claude PHP SDK (1.0.0+, beta namespace; earlier versions need `type:` on most `::with()` calls), that element is `Anthropic\Beta\Agents\BetaManagedAgentsMCPToolsetParams`.

```php
$agent = $client->beta->agents->create(
    name: 'GitHub Assistant',
    model: 'claude-opus-5-6',
    mcpServers: [
        BetaManagedAgentsURLMCPServerParams::with(
            name: 'github',
            url: 'https://api.githubcopilot.com/mcp/',
        ),
    ],
    tools: [
        BetaManagedAgentsMCPToolsetParams::with(mcpServerName: 'github'),
    ],
);
```